A company that reaches Claude through Microsoft Foundry for one product and Amazon Bedrock for another can get OpenTelemetry spans for message requests in both. The same is true on Amazon Bedrock (bedrock-runtime), Claude Platform on AWS, the Claude API, and both the Anthropic managed and the Google managed versions of Claude Models on Google Cloud. That adds up to seven platforms, and the API that every one of them lists for the Anthropic SDK's OpenTelemetry tracing, with no model excluded, is the Messages API.